**Q: I assume a wrong shift boundary would throw off the OEE in the Claude for Manufacturing morning report. Is that right?**

Yes, and it affects every OEE (overall equipment effectiveness) figure. The plugin's `daily-production-report` skill computes availability against planned production time, so an incorrect shift boundary carries straight into each OEE number. The onboarding reference `time-config.md` adds that the damage goes beyond that one metric. OEE is the number everyone in operations knows by heart, so a wrong one destroys trust in the whole report. That is why the plugin's onboarding time interview pins down shift and day definitions for each site.